`computer_toolset_20260801` is the `type` of the computer toolset in the Claude Messages API (`POST /v1/messages`). It is one entry in the `tools` array, without a `name`, and it declares the computer tool family. What the model receives is the family's tool, with its schema stripped of any member that the entry's `configs` object disables.

```json
[{"type": "computer_toolset_20260801"}]
```